**`toStandardJsonSchema` with `betaStandardSchemaTool`**

`toStandardJsonSchema`, exported by `@valibot/to-json-schema`, wraps a Valibot schema for use as the `inputSchema` of `betaStandardSchemaTool`. That beta helper in the Anthropic TypeScript SDK defines tools from Standard Schema libraries. Valibot itself is imported as the namespace `v`, and the wrapped schema sits alongside `name`, `description` and `run`.

```ts
import { betaStandardSchemaTool } from '@anthropic-ai/sdk/helpers/beta/standard-schema';
import * as v from 'valibot';
import { toStandardJsonSchema } from '@valibot/to-json-schema';

const weatherTool = betaStandardSchemaTool({
  name: 'get_weather',
  inputSchema: toStandardJsonSchema(
    v.object({
      location: v.pipe(v.string(), v.description('The city and state, e.g. San Francisco, CA')),
      unit: v.optional(v.picklist(['celsius', 'fahrenheit']), 'fahrenheit'),
    }),
  ),
  description: 'Get the current weather in a given location',
  run: async (input) => {
    return `The weather in ${input.location} is ${input.unit === 'celsius' ? '22°C' : '72°F'}`;
  },
});
```